Prompt caching, the Batch API and usage monitoring are three ways to cut Claude API costs apart from choosing a suitable model. Prompt caching reduces the cost of context that is repeated. The Batch API suits tasks that are not time-sensitive. Monitoring means tracking token consumption to identify where optimization is possible. The Batch API and prompt caching discounts can be combined, although the batch discount doesn't apply to Claude Managed Agents sessions.